Getting the Anthropic C# SDK's spans into an application's traces required a step on the application side when native OpenTelemetry tracing arrived in version 0.8.0 of the Foundry package, `Anthropic.Foundry`, on 2026-10-14. The tracer provider had to be given the SDK's source. If the SDK's spans were wanted, the value to add was `com.anthropic.sdk.csharp*`, asterisk included.